While writing an incident report for a code-review tool, an engineer copies the timestamp from Anthropic's notification and records it as the moment the encryption key broke. The key management logs show an earlier time. Her date parser also choked on the value `2026-11-20T09:14:07.482913Z`.

Both surprises follow from how organization webhooks (beta, Claude API) fill in `created_at`. In `external_key` events, which concern customer-managed encryption keys, the field records when Anthropic first tried to send the event. It doesn't mark when the key failed or recovered. In `external_storage` events, which concern customer-owned storage buckets, it likewise records the first send attempt and not the time the daily check ran.

In both groups the value can include fractional seconds, so her parser needs to accept them. Her report should label `created_at` as the first send attempt.